# Code review: a Python compaction step for Claude Sonnet 5.6

This excerpt uses the Anthropic Python SDK and on-demand compaction, the Claude API beta that returns a signed summary block to replace earlier messages. The surrounding conversation uses prompt caching, and `response` is the latest reply.

```python
size = response.usage.input_tokens + response.usage.output_tokens
if size > LIMIT:
    summary = client.beta.messages.create(
        model="claude-sonnet-5-6",
        max_tokens=16000,
        system=SYSTEM,
        betas=["compact-2026-09-04"],
        messages=history,
        compaction={"type": "summarize", "instructions": "Summarize."},
    )
    if summary.stop_reason == "compaction":
        block = summary.content[0].model_dump()
        block["content"] = block["content"].strip()
        history = [{"role": "assistant", "content": [block]}]
        show_to_user(block["content"])
```

**Size estimate.** With caching, `input_tokens` excludes everything up to the last cache breakpoint. Add `cache_read_input_tokens` and `cache_creation_input_tokens`, or the check will undercount.

**Instructions.** `"Summarize."` is non-blank, so it entirely replaces the API's own prompt. There is room for up to 16,384 characters: name what must be retained and tell the model not to call tools. On Claude Sonnet 5.6 and Claude Opus 5.6, the default prompt also says to omit values that the system prompt or system messages say not to reveal, keep each protecting rule, and allow what the user shared. A replacement should repeat that.

**Editing the block.** The `.strip()` call can change `content`. Modifying the block's `content` or `signature` produces a 400 `compaction_content_mismatch` or `compaction_signature_invalid`. Extra fields such as `citations: null`, which a plain `model_dump()` can add, cause a 400 validation error ending in `Extra inputs are not permitted`. Pass the block through untouched:

```python
history = [{"role": "assistant", "content": summary.content}]
```

**Display.** Remove `show_to_user`. A summary can still contain confidential values and shouldn't be shown to end users.